**I'm a bit nervous about letting Claude publish ads for me with QuickDesign. My understanding is that nothing starts spending until I switch it on myself. Have I got that right?**

Yes. `quickdesign meta publish`, the QuickDesign CLI command that creates Meta ads from your designs, sets status=PAUSED on the campaign, the ad set and each individual ad. No ad delivers and none of your budget is spent until you activate the campaign in Meta Ads Manager. The QuickDesign skill instructs Claude to tell you this after every publish, for two reasons: it is reassuring, and activation is a manual step that you must perform before the ads can run.